Five designers report to Kwame, and each writes specs differently. Reviewers hunt for the open questions in one document and can't find the record of decisions in another. Kwame circulated a style memo, but the formats drifted apart again.

One of his designers has already customized /design-handoff, the skill from the Design plugin for Claude Cowork that generates developer handoff specs from a design. A customized /design-handoff carries its owner's section order, decision-log format and contradiction flags. The fix is to share that skill with the teammates. Every designer on the team then writes specs the same way, and reviewers know exactly where to look, no matter who owns the project.